Searching for a per-session fee gets an engineer at a board-game subscription service nowhere. He wants one price to paste into a proposal for automatically reviewing what the service's agents do on self-hosted Claude Managed Agents.

The feature he is pricing is risk detection, and its cost comes from model calls: each review calls Claude Haiku 5.5. The rates to look up are therefore that model's. Model pricing lists Claude Haiku 5.5's rates on the Claude API, and those are the reference rates for risk detection.

His proposal should keep two things apart. Model pricing tells him what Claude Haiku 5.5 costs on the Claude API. The party that bills for the review calls is the server's inference provider, because the calls go through it. He cites the first as his rate reference and names the second as the source of the charges.